**One row per person for a whole month**

Marguerite, a finance analyst, builds monthly Claude usage totals by downloading thirty daily reports and adding every column in a spreadsheet. Anything distinct that appears on several days gets counted repeatedly.

The Claude API's List User Activity endpoint (Claude Enterprise plan, `read:analytics` scope) has a rollup mode, which returns one row per entity aggregated over a date range. Setting `starting_date` enables it:

```
GET /v1/organizations/analytics/users?starting_date=2026-04-01&ending_date=2026-05-01
```

The value is an inclusive UTC date in YYYY-MM-DD format, no earlier than 2026-01-01, and cannot be combined with `date`. Addable counters are summed across days. A distinct count is never summed where that could double-count: it is recomputed exactly, approximate with typical error under 2%, or null. Creation-event counts are an exact per-day sum, since their daily values cannot overlap. Each field's description says which treatment applies.